**Q: grep and sed are getting awkward now that my plugin settings include lists. I think a real YAML tool can read the frontmatter instead. Does plugin-dev show that?**

It does. For complex YAML in a Claude Code plugin's `.claude/plugin-name.local.md` file, the plugin-settings parsing guide in the plugin-dev toolkit (anthropics/claude-plugins-official) offers `yq`, installed with `brew install yq`. The frontmatter, meaning the YAML between the `---` markers, is still extracted with `sed` and is then piped to `yq`:

```bash
FRONTMATTER=$(sed -n '/^---$/,/^---$/{ /^---$/d; p; }' "$FILE")

ENABLED=$(echo "$FRONTMATTER" | yq '.enabled')
LIST=$(echo "$FRONTMATTER" | yq -o json '.list_field')

echo "$LIST" | jq -r '.[]' | while read -r item; do
  echo "Item: $item"
done
```

`yq '.enabled'` returns a single field. For a list, `yq -o json '.list_field'` outputs JSON, and `jq -r '.[]'` yields the items for the loop.